Remove Plugin Installation Setting is a Claude API endpoint that removes an organization-owned Plugin's own installation setting for the whole organization or for one RBAC Group. A Plugin's installation settings are what say which members it is for. The method is `DELETE`, and the path ends in a `{target}` segment after the Plugin's `installation_settings` path:

```
DELETE /v1/organizations/plugins/{plugin_id}/installation_settings/{target}
```